`.or_null()` turns a `None` into an explicit `null` in Claude API requests made with Anthropic's beta Rust SDK. It comes from `anthropic::OptionExt` and applies to an `Option` given to the setter of a nullable field, one that accepts `null`. Treat it with care: a `null` often clears a value that was stored earlier. If all you want is for the field to be absent, call `.or_unset()` instead.

```rust
use anthropic::OptionExt;
```